# Always present or conditional: a comparison for `anthropic_beta_claude_tag_bundles`

The `anthropic_beta_claude_tag_bundles` data source in the Anthropic Terraform provider, which is in public beta, reads Claude Tag Bundles. Some of what it sends and returns is there every time, and some depends on the configuration or on the Bundle.

## What goes out in the `anthropic-beta` header

| Value | When it is sent |
|---|---|
| `experimental-claude-tag-2026-10-21` | Always |
| The provider's `betas` | Along with the always-sent value |
| The data source's `betas` | When this optional List of String is set |

The data source's `betas` argument is additive. Its values join `experimental-claude-tag-2026-10-21` and the provider's own `betas` in the same header.

## What comes back for each Bundle

| Attribute | Meaning | Documented rule |
|---|---|---|
| `id` | The Bundle's identifier | Starts with `capp_` |
| `display_name` | The Bundle's name | Always set |
| `description` | What the Bundle is for | Null when the Bundle has none |
| `instructions` | Instructions for Claude | Null when the Bundle has none |

A configuration can count on a name for every Bundle and on the `capp_` prefix at the start of every identifier. It cannot assume text in `description` or `instructions`.

Those two nullable attributes serve different purposes. `description` explains the Bundle's purpose. `instructions` is written for Claude, and its text is added to the instructions of each session that can use the Bundle. To see what a Bundle adds to a session's instructions, read `instructions`; to see what the Bundle is meant for, read `description`.